**Message history in Claude API conversations**

Message history is the list of earlier user and assistant messages in a conversation with Claude. Claude does not store it between API calls, so the developer must manage it manually. In Python this means keeping a `messages` list, appending each turn to it, and passing the list to `client.messages.create()`. The rule applies to tool-enabled conversations too: their message formats are more complex, but the principle of maintaining complete history stays the same. The Claude Academy course on Claude with Google Cloud's Vertex AI calls this the critical part of handling tool responses.